**Showing plugin install progress in a custom interface**

An application that wraps a non-interactive Claude Code run (`claude -p` with `stream-json` output) can display progress while marketplace plugins are installing ahead of the first turn. This requires setting `CLAUDE_CODE_SYNC_PLUGIN_INSTALL`. Claude Code then sends events with `type` equal to `"system"` and `subtype` equal to `"plugin_install"`, each identified by a `uuid` and tied to a session by `session_id`. They are known as `system/plugin_install` events.